# Questions from a new administrator about Compliance API roles

**Our company uses Claude Enterprise with several linked organizations. Does each one enable the Compliance API separately?**
No. The primary owner enables it once, and that action covers every linked organization. If the company is under Centralized Management, the job belongs to a parent organization owner instead.

**What about a team that has only a Claude Console organization?**
A standalone Claude Console organization is one with no parent organization. If it is eligible, one of its organization admins enables the Compliance API. Other kinds of organizations, including those with Enterprise Frontier Safeguards, follow the Compliance API setup instructions for their case.

**I opened Claude Console to create an Admin API key for the Enterprise parent, and the parent isn't listed. Is my account missing a permission?**
The absence is expected. The parent organization in Claude Enterprise exists to centralize identity across the linked organizations, and it runs no workloads of its own. It never shows up in Claude Console, which lists only the Claude Console organizations linked beneath it. There is no parent entry to select when you create an Admin API key.

**Where does a key with full Compliance API access come from, then?**
It comes from claude.ai. The primary owner or an organization owner creates a Compliance Access Key there. Full access means the Activity Feed, which is the log of who did what and when, plus chats, files, projects, sessions, users, organization metadata and organization settings.